A bike shop's chatbot uses Claude to tell riders which parts fit their frame. Its developer improves it in rounds: look at the wrong answers, adjust the prompt, rerun all the questions, post the new score. Each round the bad answers she looked at turn good, yet customers report the same mistakes.

The `/claude-api hillclimb` workflow, which iteratively improves a Claude-powered app against a fixed eval, expects this. Its analyzer reads transcripts to propose changes and, by design, fixes the specific cases it sees, so a score on those cases is overfit. The reported number must come from cases the analyzer never read. By default the prompts are split at random, stratified by `tags[0]` and never by baseline score, into *train*, whose transcripts the analyzer reads, and *test*, which is scored every round but never opened. The result is the test-set change versus the starting point.